When a solar installer acquired a smaller rival, it ended up with two private certificate authorities. The assertion-signing service used by its site-survey agents has a certificate from one. The OAuth token server has a certificate from the other. The developer supplied one trust file and assumed it covered both services.

A self-hosted Claude Managed Agents server keeps the two apart. With `inference.credentials.supplier: oauth_exchange`, the short-lived token supplier for a model gateway, there are two optional trust settings. `inference.credentials.assertion.auth.ca_file` names the certificate authorities that the server trusts for the assertion callback. `inference.credentials.exchange.ca_file` names those that it trusts for the token endpoint. Each is the path of a PEM file, and neither has a default.

```yaml
inference:
  credentials:
    assertion:
      auth:
        ca_file: /etc/certs/signer-ca.pem
    exchange:
      ca_file: /etc/certs/token-server-ca.pem
```

This excerpt shows only the trust settings. The required callback and exchange settings sit beside them.